**The agent object in Claude Managed Agents**

Claude Managed Agents starts every flow from an agent. An agent is a persisted, versioned configuration that describes which Claude model to run and what it can do. A developer creates it once and then refers to it by ID each time a session, meaning a stateful interaction with that agent, is started. Without an existing agent there is nothing for a session to point to, so no session can begin.

The request body that defines an agent is flat. Fields such as `model`, `system` and `tools` sit at the top level of the object, and there is no enclosing `agent:{}` wrapper around them.

Only two fields are mandatory. The `name` field is a human-readable string, and the `model` field identifies the Claude model. Everything else is optional: `system`, `tools`, `mcp_servers`, `skills`, `description`, `multiagent` and `metadata`. The smallest valid definition therefore has two keys:

```json
{
  "name": "Release notes writer",
  "model": "claude-opus-5-6"
}
```

The `model` field accepts two forms. A bare string, as above, carries just the model ID. An object of the shape `{id, speed?, effort?, inference_geo?}` carries the ID together with optional settings, for example `{"id": "claude-opus-5-6", "effort": "high"}`.

Three of the optional fields hold text or labels. The `system` string contains the system prompt, the `description` string says what the agent is, and the `metadata` object stores arbitrary key-value pairs. A fuller definition adds them beside the required fields:

```json
{
  "name": "Release notes writer",
  "model": {"id": "claude-opus-5-6", "effort": "high"},
  "system": "Write concise release notes.",
  "description": "Drafts release notes for the web team",
  "metadata": {"team": "web"}
}
```